Exfiltration controls for the Claude Platform web fetch tool run from removal to restriction. The most complete option is to disable the tool entirely. The others keep it enabled under limits:

* `allowed_domains` restricts fetches to known safe domains.
* `max_uses` limits fetches per turn, although a turn resumed with a resumption token through Resumable Messages (beta) can exceed it.
* `url_sources` stops client-side tool results, which the application returns from its own tools, from counting as a source of fetchable URLs.